**What fields come back from Get Review Case?**

*I'm defining a data type for the success response of `GET /v1/compliance/review/cases/{case_id}`. What top-level keys should I expect?*

A 200 response from this beta Claude API endpoint is a `BetaComplianceReviewCase` object, the record of an organization's messages that Anthropic flagged and sent to the organization to review. It includes these fields:

- `id` and `type`
- `created_at` and `updated_at`
- `organization_id` and `workspace_id`
- `enforcement_action` and `enforcement_actions`
- `policy_categories`
- `status`
- `transcripts`

The `type` field is set to `"compliance_review_case"`. Note that `enforcement_action` (singular) and `enforcement_actions` (plural) are two separate keys, so give each one its own member. The object refers to messages by ID and doesn't carry their content.